Transcript and chat content in Zoom RTMS is marked with content type 5, named `TEXT`. Raw audio data uses 2 (`RAW_AUDIO`) and raw video data uses 3 (`RAW_VIDEO`), while real-time audio/video has the value 1 (`RTP`). A file stream is 4 (`FILE_STREAM`), and the default is 0 (`UNDEFINED`). The Zoom plugin's `rtms` skill, part of the anthropics/knowledge-work-plugins repository, lists all six of these numbers as members of the enum called `MEDIA_CONTENT_TYPE`.